**Q: We've built an automated reviewer. My understanding is that Anthropic suggests running a new one in shadow mode first and testing it adversarially before trusting it. Right?**

Yes, and there is a third step as well. Anthropic's webinar "How Anthropic secures its agents" lists, under "Earn trust in automation," three practices for new reviewers: pilot them in shadow mode, red-team them, and sample their approvals. Red-teaming is the adversarial testing, and sampling means checking a portion of what the reviewer approved. Anthropic presents these as steps that attendees of the January 20, 2027 session could apply to their own agents.